**Q: Not on v6.7.2.26830 of the Zoom Windows Meeting SDK. How do I check which methods I must implement?**

Search the SDK headers directly. The `zoom-meeting-sdk-windows` skill, in the partner-built Zoom plugin of Anthropic's knowledge-work-plugins repository, advises this command for any version other than v6.7.2.26830:

```bash
grep "= 0" SDK/x64/h/*.h
```

It looks through the `.h` files in `SDK/x64/h/` for lines containing `= 0`, which is how the skill verifies the required methods. The check matters because the skill's documents were written against v6.7.2.26830, and it cautions that other releases may require different callback methods. It also says that all virtual methods must be implemented, including WIN32-conditional ones.